**Troubleshooting: a skill in Claude was switched off and the member did not do it**

*Symptom.* A member of your organization reports that a skill which had been turned on for them automatically is now off, and they did not turn it off.

*Where to look.* Query the Claude Compliance API activity feed, GET `/v1/compliance/activities`, for the type `claude_skill_auto_disabled` (object `ClaudeSkillAutoDisabled`). It is recorded when a skill that was switched on automatically is switched off automatically for a member, with no action by that member. Three fields are required: `actor`, `reason` and `user_id`. Match `user_id` to the person who reported the problem, because it names the member who lost the skill.

*Reading the cause.* The `reason` field has three possible values.

| Value | Meaning |
|---|---|
| "content_changed" | A change to the skill was saved or attempted, or the skill was scanned again, and it could not be confirmed as still eligible to be on automatically. |
| "auto_enable_reverted" | Anthropic turned off skills that had been turned on automatically. This was not a response to a change to this particular skill. |
| "unspecified" | The third permitted value. |

A "content_changed" reason does not prove that an edit was saved. An attempted change or a new scan can lead to the same value.

*Identifying the skill.* Use the optional fields `skill_id` and `skill_name`. The optional `skill_version` holds the version the member had just before the skill went off, and it is absent when that version is not known. If the skill had been on because someone shared it, `shared_by_user_id` can name the member who shared it.